Which Claude models can stream a status line while they think? Grouped by family, the Opus IDs are `claude-opus-5-6`, `claude-opus-5-5`, `claude-opus-5`, `claude-opus-4-8`, `claude-opus-4-7`, `claude-opus-4-6` and `claude-opus-4-5-20251101`. Sonnet has `claude-sonnet-5-6`, `claude-sonnet-5-5`, `claude-sonnet-5` and `claude-sonnet-4-6`, while Haiku has `claude-haiku-5-5` and `claude-haiku-4-5-20251001`. Fable contributes `claude-fable-5-2`, `claude-fable-5-1` and `claude-fable-5`, and Mythos adds `claude-mythos-5-2`, `claude-mythos-5-1`, `claude-mythos-5` and `claude-mythos-preview`. Either thinking mode, extended or adaptive, is compatible. The Messages API feature in question is thinking titles, which is in beta and made for Claude 4 and later models.